CMEK, short for customer-managed encryption keys, has a Claude-side setup that begins once the AWS KMS key exists, and the steps depend on the product. Claude Platform takes three actions: add the key, verify it, and attach it to a workspace. Claude Enterprise takes one: add a single key, which then covers the entire organization. The attach step on Claude Platform and the add step on Claude Enterprise are both permanent, since the key can't be removed or replaced afterward.